A conference organizer is preparing a panel on where security tooling is headed and wants a practitioner's statement on whether future tools should copy human workflows.

Jackie Bow, technical lead for Anthropic's Detection Platform Engineering team, offered one while discussing CLUE (Claude Looks Up Evidence), the detection and response platform her team built with Claude Code. She framed it through "the bitter lesson," the AI research observation that encoding human-specific reasoning into models consistently underperforms giving them general capabilities and letting them find their own approaches. Applied to security operations, she said: "We spent years building systems that encoded how humans investigate. The next generation of tools should give models the capability to investigate and let them find better approaches than we would have prescribed."